Farid installed a legal plugin this morning, skipped its setup, and now has a supplier's AI contract to review. When the practice profile of Anthropic's ai-governance-legal plugin (claude-for-legal repository), the `CLAUDE.md` file holding the team's positions, still contains `[PLACEHOLDER]`, the vendor-ai-review skill tells Claude to say that the profile isn't configured and to offer two choices. One is to run the setup interview, described as taking 2 minutes, after which the review is tailored to the team's positions:

```
/ai-governance-legal:cold-start-interview
```

The other is to say "provisional" and get a review against generic defaults, with every output tagged `[PROVISIONAL — configure your profile for tailored output]`. The skill presents the second path as a way to see what it does before committing.